A trivia-night host projects Claude's long round introductions onto a screen as they stream. After an interruption, a few words appear twice. The developer's fix compares strings and trims overlaps, which occasionally removes a phrase that was meant to repeat.

Resumable Messages (beta, header `resumption-2026-10-08`) makes the comparison unnecessary. Each `content_block_delta` has a `replayed` field: `true` means that the paused response already returned this output, and `false` means that it is new. The display skips a replayed delta if it already showed that output. In Python, on parsed text deltas:

```python
text = event["delta"]["text"]
block_text += text
if not (event["replayed"] and already_on_screen):
    screen.write(text)
```

The skip applies to the screen only. The stored block is still built from every delta, including the replayed ones.